**There seem to be two host lists, one on the credential and one on the server. How do they relate in self-hosted Claude Managed Agents?**

The credential's list has to fit inside the server's. The server's `egress.allowed_hostnames` setting names the hosts that the egress gateway, the sandboxes' proxy to the internet, will connect to. An environment variable credential names, in `allowed_hosts`, the hosts that receive its secret. Every entry in `allowed_hosts` must also be in `egress.allowed_hostnames`, and the credential's `networking` must have the type `limited`. Break either rule and the server returns a `400` error that names the field.

When you add a host to the server's list, apply the change afterward. On Docker Compose, run:

```bash
docker compose up -d
```

On Kubernetes, follow the "Apply a change to the settings file" steps.